**Finished, or waiting for a person?**

An idle Claude Managed Agents session is ambiguous. Its agent may have completed the job, or it may have called a custom tool, for example `escalate`, and be waiting for the result. A server resolves this by fetching events with the Python SDK's `client.beta.sessions.events.list` and searching for unanswered `agent.custom_tool_use` events. Unanswered calls go to a review queue, and otherwise the run gets finalized. The check is needed because both cases trigger the same webhook, `session.status_idled`.

```python
# has_result, enqueue_for_review and finalize_run are your own functions
if event["event_type"] == "session.status_idled":
    events = client.beta.sessions.events.list(session_id=session_id)
    unanswered = [
        e for e in events.data
        if e.type == "agent.custom_tool_use" and e.name == "escalate"
        and not has_result(events, e.id)
    ]
    if unanswered:
        for call in unanswered:
            enqueue_for_review(session_id, call.id, call.input)
    else:
        finalize_run(session_id)
```